**A conversation before the first realm is built**

Two engineers were preparing Keycloak to accept the workload authorization grants that their self-hosted Claude Managed Agents deployment signs.

"The procedure is long," the newer one said. "Which steps can we drop?"

"None. Keycloak takes the grants, but it never looks at `typ`, `agent_id`, or `resource`. The steps exist to cover those three gaps."

"Cover them how?"

"For `typ`, we require the `platform` claim. For `resource`, we build a realm just for this purpose. For `agent_id`, every agent has its own user."

"We already run a realm. Why not reuse it for both of our MCP servers?"

"Because one server could then get a token that the other accepts. The rule is one deployment's agents and one MCP server with one tenant per realm. We also ask the operator to list only that server's full URL for the realm, with nothing else served under its path."

"Could a group hold the roles, so the users are quicker to make?"

"No, the users belong to no group. The operator sends us each agent's ID and scopes, subagents included. We create a user for each and, on **Role mapping**, give it only the roles of its scopes. The `default-roles-` role that Keycloak adds is allowed to stay."

"How often do we come back to this?"

"The realm is a one-time job per MCP server. Scope steps recur whenever a scope is added, and agent steps whenever an agent is."

"And the settings the procedure never mentions?"

"Those keep their defaults."